A yoga studio owner set her reports to arrive in Canva, but she never linked her Canva account. She asks what to promote this month and wonders whether the request will simply fail.

The content-strategy skill in Anthropic's Small Business plugin has a fallback for this. When the owner's stored output preference is Notion or Canva but that connector is not connected, Claude is told to deliver the 30-day content brief as the visual artifact instead. The visual artifact is the skill's default format, an HTML page in the house style.

The skill also requires Claude to say that the missing connection is the reason for the different format. The studio owner therefore still receives her brief, and she learns why it came as an HTML page and not as a Canva Doc. The same applies to an unconnected Notion account.